An appellate lawyer already keeps personal notes for Claude in his home folder, covering his writing preferences and side projects. Installing a legal plugin, he asks whether its setup will draw on those notes automatically. The cold-start-interview skill of the litigation-legal plugin, in Anthropic's claude-for-legal GitHub repository, says it will not. Its list of things it does not do includes reading the user's personal `~/CLAUDE.md` or other ambient context without asking. That personal file is separate from the practice profile the interview writes, which sits at `~/.claude/plugins/config/claude-for-legal/litigation-legal/CLAUDE.md`. Under the skill's instructions, Claude is to ask him before reading the personal file or similar context during the interview.